**Controlling a hook from a JSON file**

When a Claude Code hook should behave according to settings, its script can load them from a JSON configuration file. The plugin-dev toolkit's hook-development skill shows this with a file at `$CLAUDE_PROJECT_DIR/.claude/my-plugin.local.json`, which the script queries with jq:

```bash
CONFIG_FILE="$CLAUDE_PROJECT_DIR/.claude/my-plugin.local.json"
strict_mode=$(jq -r '.strictMode // false' "$CONFIG_FILE")
```

What the hook does next depends on the values it finds. In the skill's Common Hook Patterns reference, this technique appears as Pattern 10 under the title "Configuration-Driven Hooks".